An OpenTelemetry collector's authentication header, such as `authorization`, is the typical request header that an Anthropic telemetry destination attaches to each delivery. Once configured, header values cannot be read back from the API; a read exposes the names alone, through `header_names`. The Anthropic Terraform provider accepts these headers as a map of strings marked sensitive and write-only, the `headers_wo` argument of the `anthropic_telemetry_destination` resource.